**Q: Bash tool, Claude API. Command timed out. Which role sends the error, and what does the JSON look like?**

The role is `user`. When Claude requests a shell command with a `tool_use` block and your application cannot finish it, you continue the conversation with a `user` message holding a `tool_result` block:

```json
{
  "role": "user",
  "content": [
    {
      "type": "tool_result",
      "tool_use_id": "toolu_01A09q90qw90lq917835lq9",
      "content": "Error: command did not finish within 30 seconds",
      "is_error": true
    }
  ]
}
```

Set `tool_use_id` to the `id` of the `tool_use` block that asked for the command. The `content` string explains the timeout, and `"is_error": true` marks the call as failed. A successful result travels in a `user` message too, carrying the command's output.